**Worked example: reading an adoption dip in a Claude Tag data agent**

Suppose a company runs Claude Tag as a data analytics agent in Slack, instrumented the way Anthropic's data team described on August 13, 2026. One week, the adoption figure for a single domain falls. This scenario is hypothetical, and the interpretation follows Anthropic's guidance.

**Know what the number measures.** In Anthropic's setup, adoption is the share of agent queries that pass through the governed layer instead of ad hoc SQL, split by surface and domain. A second view, correctness, tracks 👎 reactions and corrections by domain and stands in for accuracy between eval runs. Anthropic's team found adoption the most actionable number it tracked.

**Consider the two usual causes.** The team says such a dip almost always means that a skill file (a markdown file of instructions for Claude) has drifted, or that a new class of questions has arrived that the semantic layer doesn't cover.

**Check skill freshness.** Anthropic's end-to-end test for distribution, whether mounted-repo or skills-over-MCP, is to edit a skill file and confirm that Claude Tag picks it up within the SLA.

**Note why the history exists.** The dip is visible only because events were logged. Anthropic advises logging from the very first question, since nobody will instrument month-old conversations afterward. Telemetry is third in the team's recommended order:

1. Permissions, decided before any agent code, as access is easier to widen than to claw back
2. Distribution
3. Telemetry from day one
4. A knowledge index, once the data path is stable
5. Analytics skills such as forecasting, cohorts, and funnels, written after the data-access skill and guided by real questions